**Three causes behind `injection failed` on a Google Cloud connection**

An `injection failed` error with HTTP 502 on a Google Cloud identity in Claude Tag's federated agent access gives no hint about which setting is wrong, so the admin has to consider each candidate. A VPC Service Controls perimeter may have refused the call. The federated identity may lack the ability to act as the service account entered for the connection. Or the provider in the workload identity pool, or its attribute condition, may not accept Claude's token. Any of these shows up as Google refusing the token exchange or the impersonation after it.